# Timeline of a Chain 5 Sourcing Event

In the Claude for Manufacturing plugin, Chain 5 is named "supplier-caused escape to alternate source." The `supplier-quote-request` skill is its final step. A run passes through these moments.

**1. Trigger.** The `root-cause-capa` skill hands over a supplier-caused flag, so that a quality finding starts a sourcing action. A second entry point also exists: a quote that needs an outside process or a bought-in item priced.

**2. Reading the flag.** Its confidence shapes how the work is described. With `confidence: low`, the skill carries out an exploratory alternate-source search, labels it that way, and avoids framing it as the answer to an established supplier failure.

**3. The package goes out.** When the buyer says the request for quote (RFQ) went out, the skill records `rfq_issued_at` in its own sourcing record. The value is not written back onto the flag, which is an inbound payload the skill consumes. The time from sourcing trigger to RFQ issued is the second segment of Chain 5's escape-to-RFQ metric, starting where the `root-cause-capa` segment ends. The skill's other metric is buyer hours per sourcing event.

**4. The due date passes.** A supplier that has not replied is recorded as `no response`, with days past due, and the skill produces a chase draft. The event stays open, and the comparison states that the bid is missing.

**5. The award returns.** For an event started by a quote, the awarded bid goes back to `quote-build`. The buyer makes the selection.

**Outside the measured gain.** The skill makes no claim to shorten requalification lead time, since samples, first article and PPAP "take what they take."